**Which clouds can host the bucket for Enterprise Frontier Safeguards? We're an AWS shop with tight org-wide policies.**

The bucket for Enterprise Frontier Safeguards (EFS, in beta) on Claude Platform can be on Amazon S3 or Google Cloud Storage, in a region that EFS supports. For Amazon S3, Anthropic recommends `us-east-1`. Pick the cloud account and region before you begin setup.

Your org-wide policies deserve a check now. If your AWS organization uses resource control policies (RCPs) to block outside accounts, you need an exception for Anthropic's AWS account, since Anthropic reads from and writes to the bucket. Ask for that exception early.